Scheduled tasks that never ran on a device unable to run Claude's virtual machine begin at their next scheduled time once Claude Desktop on third-party (3P) is updated. Missed runs aren't made up, and a one-time task that is already past due is turned off. The update in question is Claude Desktop 20.3155.0. Before it, such devices run no tasks, and a home-screen message opens a Chat conversation when Unified Claude is on. The exception is Windows devices where the app discovers the problem only through a failed virtual machine start, since tasks start there in every version.